Reliable, personalized email messaging was a task on which customers of Clay, an AI-powered sales outreach platform, often reported that Claude performed best. They also regularly said its emails sounded more human and natural than emails written by other large language models, according to Clay's Head of Product Marketing, Mishti Sharma. Both reports appear in Anthropic's Clay case study, which highlights Claude 3 Haiku but ties the email feedback to Claude without naming a version.